Yuki has kept one long Claude chat going for months about her thesis. Today she asks Claude to upload the latest chapter to her connected storage app, and it can't, although a classmate does the same thing without trouble.

What she's after is file transfers with connectors, the beta feature that lets Claude send files to connected apps and save files from them. Some chats, including many older ones, can't send or save files. The first fix has two parts: update the Claude app to the latest version, then start a new chat and make the request there. In Claude Code, the equivalent is updating to the latest version and starting a new session.

If a new chat doesn't help, availability may be the cause. The beta is rolling out gradually on Pro, Max, and Ultra plans, and the Free plan will follow.